Claude Sonnet 5.6 has Messages API support for effort, which trades thoroughness against token efficiency, on all listed cloud platforms but one. Amazon Bedrock is the exception: there the model appears for effort under Managed Agents only. Amazon Bedrock (bedrock-runtime), Claude Platform on AWS, both Claude Models on Google Cloud offerings and both Microsoft Foundry hostings list it for the Messages API, and that includes Microsoft Foundry (hosted on Azure).